**Which syscalls does srt block on Linux to keep a command from leaving its namespaces, and with what errno?**

The seccomp isolation layer of Anthropic Sandbox Runtime (`srt`) installs a second filter beside the Unix-socket one. These calls are refused with `EPERM`:

- `unshare` and `clone` with the user-namespace or the mount-namespace flag
- `setns`
- `mount`, `umount2`, `pivot_root` and the newer mount calls

`clone3` is refused with `ENOSYS`, which sends libc and the language runtimes to `clone`; a direct `clone3` call has no fallback. In addition to the filter, `user.max_user_namespaces` is set to zero in the seccomp helper's own user namespace.